A drone-survey startup has not yet settled where it will buy access to Claude. Its field-report assistant depends on a hosted flight-log tool server, and the founder wonders whether any of the options offers that kind of connection as a finished, non-beta release.

The capability in question is the MCP connector, which lets the Messages API connect to remote Model Context Protocol (MCP) servers without a separate MCP client. Four platforms offer it, and the status is the same on all of them:

| Platform | Status |
| --- | --- |
| Claude API | beta |
| Claude Platform on AWS | beta |
| Claude Models on Google Cloud (Anthropic managed) | beta |
| Microsoft Foundry | beta |

Release stage therefore doesn't separate the candidates. On whichever of the four the startup picks, the flight-log server must be publicly exposed through HTTP.